"Intelligent observability platform" is how one of Anthropic's 19 tracing partners is characterized, and the phrase belongs to New Relic. "Observability platform for the new shape of software" belongs to Honeycomb. Teams already running one of these can view OpenTelemetry traces of Claude Messages API requests, tool uses and Managed Agents sessions there, with the request records sent over OTLP, the OpenTelemetry Protocol.